**Filling in a runbook for the day Anthropic replaces the transparency log's ECDSA key. Is the action date "before" or "on" the switch?**

That depends on what does the verifying for your Access Transparency log (beta). The switch date is the day the new key starts signing checkpoints.

With `axt-verify`, write "on." Anthropic publishes the release carrying the new key on the switch date, so that is when you upgrade. A release lacking the key in use fails with exit status `1` until you run the matching one.

With a verifier you maintain, write "before." Add the new key's fingerprint and its switch date ahead of that day. Anthropic announces a planned key in its published fingerprints table at least 30 days before the key first signs, which leaves time for the edit.